**Agent Skills: frequently asked questions**

*What do I get when I add an Agent Skill?*
You get a modular capability that extends Claude's functionality. A Skill bundles instructions, metadata and, optionally, resources such as scripts and templates. On a supported model such as claude-opus-5-6 or claude-sonnet-5-6, Claude draws on that bundle automatically whenever it is relevant to the request.

*My prompt already tells Claude what to do. How is a Skill different?*
A prompt is a conversation-level instruction, suited to a one-off task. A Skill loads on demand, so guidance that you need again and again does not have to be repeated in each new conversation.

*Must I write a Skill myself before I can try the feature?*
No. Anthropic supplies pre-built Agent Skills for common document work in four formats: PowerPoint, Excel, Word and PDF. They are offered on claude.ai, on the Claude API and on some cloud platforms. "Some" is deliberate, so confirm availability on your own cloud platform before depending on them there.

*Is the feature in beta?*
No. Agent Skills has stable status.

*Does zero data retention cover Skills?*
It does not. Agent Skills is not eligible for zero data retention (ZDR), and Skill data is retained according to standard policy. Stable status and ZDR eligibility are separate properties: Agent Skills has the first and lacks the second.